Lawve AI and The L Suite supply Claude's expert network and skills connectors for legal work. Lawve AI is a curated library of legal AI skills written by practicing lawyers, in-house counsel and legal technologists, searchable from inside Claude. The L Suite offers two MCP connectors. Lloyd lets The L Suite members connect Claude with the Braintrust member platform. TopCounsel helps any in-house counsel find the right outside counsel for a specific matter, based on The L Suite's proprietary dataset and ranking algorithm.